**Who is affected when you unblock simulator builds**

Before letting Claude build and run one iOS app in Claude Code Desktop's simulator pane (public beta, macOS), consider how far each change spreads. Every project of yours is affected by one of them, because it is stored in user settings: switching off the **Strict sandbox mode** toggle. Your teammates are affected by the other if you commit it to `.claude/settings.json`: deleting `"allowUnsandboxedCommands": false` from the `sandbox` object. Once strict sandbox mode is off, Claude may retry shell commands outside the sandbox as well.